Passing one attach doesn't end Anthropic's key check on a Google Cloud Storage bucket. If you attach the bucket to another workspace later under Enterprise Frontier Safeguards (beta), the check runs again, and its reference point is always the key in place at activation. A key swapped in between attaches therefore fails it. The setting being checked is the bucket's default encryption key, which the setup file configures and which you should leave as it is.